**`CLAUDE_CODE_PLUGIN_SEED_DIR`**

`CLAUDE_CODE_PLUGIN_SEED_DIR` is the variable for a fully offline Claude Code deployment. With it, you pre-populate the plugins directory at image build time. Choose it over `CLAUDE_CODE_PLUGIN_KEEP_MARKETPLACE_ON_FAILURE` in that situation: the latter only skips re-cloning a marketplace (a catalog Claude Code installs plugins from) whose checkout already exists, which means adding that marketplace once while online.